**Self-check: four scenarios with open workflow runs**

Each scenario involves a Claude Managed Agents session (beta) whose agent started a dynamic workflow run, a job divided among threads. Decide before reading the answer.

**1. You interrupted the session and the run paused. You then raise the budget. Will the run continue?**
Don't count on it. Raising or removing the budget resumes runs that the budget paused. For a run your interrupt paused, send a `user.message` asking the agent to resume.

**2. Your archive request succeeded while the run was open. Your stream reader waits for `workflow_run.status_ended`. What happens?**
It waits in vain. The archive ended the run with `result.type: "stopped"`, but after an archive that event doesn't reach the stream, and neither does the `phase_ended` of any phase left open. Both can be read by listing the session's events.

**3. Same situation, but you deleted the session. Which event reports the run's end?**
None. After an accepted delete, no `workflow_run` event announces it. The server might have refused either request with a 400, but it's equally allowed to accept and end the run, so send neither while the run's work still matters.

**4. A reviewer approved a tool confirmation after the run had finished with the calling thread. The response was 200. Did the tool run?**
The 200 doesn't say so. Once a run finishes with a thread or ends, a call still waiting from that thread is void and the server writes no result for it. A late tool result can be refused with a 400. Had there been only an interrupt, the call might still be waiting, and you'd need to answer it.